The Activity Feed of a Claude Enterprise organization logs Inference hooks events: configuration changes, denials by your AI security server, circuit breaker trips (which require the Compliance API to be enabled), and requests that went ahead uninspected because no verdict could be obtained. That last category has a condition. It is recorded only while **Enforce verdicts** is on and **Mode** is **Allow the request**. With **Block the request** or **Shadow mode** selected, failed requests get no individual records.